**Disambiguation: two things called "federation"**

Anyone who runs the `ant` CLI with Claude Models on Google Cloud (Anthropic managed) meets the word in two places. One is a supported way to authenticate, and the other is a set of variables to clear.

**Workload Identity Federation through ADC.** Application Default Credentials (ADC) is the Google Cloud mechanism that supplies access tokens for this offering. Every credential source that ADC supports works with the SDK client, and Workload Identity Federation is one of them, as is service account impersonation. You configure both the way you would for any other Google Cloud API. ADC is also the only route for `ant`: with this offering the CLI always gets its token there, and it takes no token provider or Google credentials object.

**Anthropic's federation variables.** These five must all be unset before `ant` runs against this offering:

```bash
unset ANTHROPIC_FEDERATION_RULE_ID ANTHROPIC_ORGANIZATION_ID \
  ANTHROPIC_SERVICE_ACCOUNT_ID ANTHROPIC_IDENTITY_TOKEN \
  ANTHROPIC_IDENTITY_TOKEN_FILE
```

Leaving them in place can go wrong in two ways. The CLI can use them instead of your Google Cloud settings. It can also refuse to continue, because it stops with an error when only some of the five are set. Clearing four and forgetting one is therefore not enough.

**When you need neither.** For local development, `gcloud auth application-default login` sets up ADC. A workload on Google Cloud, such as one on GKE, Cloud Run or Compute Engine, is served automatically by its attached service account.

To confirm that ADC is working, run:

```bash
gcloud auth application-default print-access-token
```